`POST /v1/sessions` creates a session in Claude Managed Agents (beta `managed-agents-2026-04-01`) for an agent that already exists. Its body can include `agent`, `environment_id`, `async_tools`, `title`, `resources` and `budget`. The `agent` object may carry a `version`, as below, or leave it out: `{"type": "agent", "id": "agent_abc123"}`. The `resources` array can mount a GitHub repository, and `budget` sets a spend cap whose amount is in cents.

```json
{
  "agent": { "type": "agent", "id": "agent_abc123", "version": 1 },
  "environment_id": "env_abc123",
  "async_tools": { "type": "enabled" },
  "title": "Code review session"
}
```